**Working with Files.com bundles from Claude**

Creating, finding and deleting are the actions that appear in tool names for both bundles and bundle notifications on Files.com. For notifications the names are `Create_Bundle_Notification`, `Find_Bundle_Notification` and `Delete_Bundle_Notification`, and for bundles they are `Create_Bundle`, `Find_Bundle` and `Delete_Bundle`. Adding to these, `Create_Bundle_Recipient` covers creating a recipient. Each of these tools belongs to the Files.com MCP connector in the Claude marketplace.